A division president at a distributor plans to attach an AI agent to an old order process and hopes to see the effect in profit and loss (P&L) quickly. Boston Consulting Group (BCG) reported different experience in Anthropic's 2026 State of AI Agents report: "We find clients succeed and realize P&L impact faster when they focus on transforming their systems end-to-end with agents at the center, rather than as a tack-on to legacy processes." BCG explained that the underlying AI models are racing ahead while legacy technology and processes in the enterprise lag behind. It framed the timing this way: "If 2025 was the 'year of agents', 2026 will be the year we start to put them to work." BCG added that AI transformation must serve a business strategy, with the business challenges to solve as a North Star.